Last spring a procurement manager at a furniture retailer missed a cancellation deadline and paid for another year of a scheduling tool nobody wanted. She now wants that trap caught before signing. The saas-msa-review skill in Anthropic's claude-for-legal commercial-legal plugin calls this the single most common way a SaaS deal goes wrong: nobody notices the renewal notice window, and the customer is locked in for another year at a higher price.

Its auto-renewal check has four elements. Renewal term length may be the same as the initial term, longer, or a multi-year auto-convert. The notice-to-cancel window is a number of days before renewal. Notice method may be email, written notice to legal, portal-only or certified mail. Price on renewal may be the same, CPI-capped, then-current list or uncapped discretionary. Each is compared with the team's `SaaS positions` in its CLAUDE.md playbook.